**Q: Does the Python SDK ship an `approve` helper for Claude Managed Agents async tools? I can't find one to import.**

You write `approve(call)` yourself. It can ask a person or apply a rule of your own, and it should deny when nobody is attending. Anthropic's example client wraps it like this:

```python
approval_lock = threading.Lock()

def confirm(call) -> None:
    try:
        with approval_lock:
            result = "allow" if approve(call) else "deny"
    except Exception:
        result = "deny"
    if result == "allow":
        approved.add(call.id)
    send({"type": "user.tool_confirmation", "tool_use_id": call.id, "result": result})
```

The lock means a person faces one approval at a time even when several calls ask together. A crash inside `approve` counts as a denial. The call's ID enters `approved`, the set of calls this client allowed, before `send` (a wrapper around `events.send`) posts the `"allow"`.